For every turn to be checked against the one just before it, a Python program must remember the most recent response `id`. The function below uses the Anthropic Python SDK with prompt caching and an unchanging `SYSTEM` string, appends the assistant content, and returns the new `id`. The first call receives `None`, which opts in to Claude API cache diagnostics.

```python
def ask(text, prev_id):
    messages.append({"role": "user", "content": text})
    response = client.beta.messages.create(
        model="claude-opus-5-6",
        max_tokens=1024,
        cache_control={"type": "ephemeral"},
        system=SYSTEM,
        messages=messages,
        diagnostics={"previous_message_id": prev_id},
    )
    messages.append({"role": "assistant", "content": response.content})
    return response.id

prev_id = None
prev_id = ask("Summarize section 1.", prev_id)
prev_id = ask("Now section 2.", prev_id)
```

The remembered value travels as `previous_message_id`.